"TTFT" (time to first token) is used in two senses among Claude API developers. In one, it means the wait for the first token of any kind, including a thinking token. Many people instead use it for the first output after thinking, a wait more precisely called time to first visible output. An application's code or logs reveal which of the two it is actually timing.